`high` effort is the ceiling for turning off thinking on several Claude models in the Messages API. Claude Opus 5, Claude Haiku 5.5 and Claude Sonnet 5.5 accept their thinking-off value only at `high` or a lower level. Models under this ceiling carry a second restriction: effort can't change partway through a conversation. Effort still applies to text and tool calls while thinking is off. The "Thinking types by model" listing under Thinking configuration names the models that are affected.